Victor, deputy general counsel at a sales-driven company, is asked by executives to take a harder line on stopping former staff from joining rivals. The company has employees in California.

He makes the edit with `/employment-legal:customize`, part of the employment-legal plugin in Anthropic's anthropics/claude-for-legal repository. The skill tells Claude to flag the tension whenever a change would make the practice profile, the plugin's saved settings, internally inconsistent. Victor's request matches one of the two examples the skill gives: California in the jurisdictional footprint combined with an aggressive non-compete posture.

The other example is an aggressive risk posture combined with "every termination goes to outside counsel". In either case two settings pull against each other, and Claude's instruction is to point out the conflict so that someone like Victor sees it when making the change.